**Design note: what goes in a Claude project's knowledge base and what goes in its instructions**

A project in Claude suits ongoing work more than a one-off question. The typical signs are reference materials used repeatedly, consistent requirements for Claude's responses, and several people who should work from one foundation. The first two signs map onto the two things you fill in when building a project.

**Reference materials go in the knowledge base.** This is the document area on the right side of the project's main page, labeled "Context" or "Files." Clicking "Add" or "+" there uploads files such as PDF, DOCX, CSV, TXT and HTML. Four kinds of content work well:

- reference documents, including brand guidelines, style guides and templates
- background materials, such as research reports, meeting notes and requirements docs
- examples of work that Claude should emulate
- technical documentation or specifications

**Response requirements go in the project instructions.** These describe how Claude should behave. Strong instructions usually explain what the work is about, lay out a process (plan a blog structure first, then draft), state tone and style preferences, and list specific requirements such as ending marketing copy with a call-to-action. Expertise level and response style can be set here too.

**The two parts meet in each chat.** Any conversation started within the project can automatically draw on the knowledge base and follows the instructions. A style guide uploaded once is referenced across all of the project's chats, with no need to upload it again. For a team that writes monthly reports, the template and the survey results would be files in the knowledge base, while "always follow our template" and "always cite sources" would be instructions.